Priya runs the platform team at a logistics firm. She is about to put a proxy in front of her Claude Code sign-in service and wants audit events to show each developer's address rather than the proxy's.

In Claude apps gateway, which signs Claude Code users in and forwards their model requests, the setting for this is `listen.trusted_proxies` in `gateway.yaml`. The gateway honors `X-Forwarded-For` only when the TCP peer is in that list. In the Google Cloud worked example, which is not a supported production deployment, the values depend on the front end:

- Cloud Run reached directly, with no load balancer: `169.254.0.0/16`.
- Internal Application Load Balancer in front of Cloud Run: `169.254.0.0/16`, the proxy-only subnet's CIDR, and the load balancer's IP address.
- GKE internal Ingress of class `gce-internal`: the proxy-only subnet's CIDR and the Ingress's IP address.

Per-IP sign-in rate limits use the same developer IP.